Pasting a token at a prompt and piping it to `kubectl` over standard input is how a Claude Enterprise MCP tunnel install receives its setup token, the Owner's token for the stack's setup component. `read -rs TOKEN` collects the value, and `[ -n "$TOKEN" ]` stops the creation if nothing was entered. A delete with `--ignore-not-found` runs first to clear an old copy.

```bash
kubectl -n mcp-tunnel delete secret tunnel-setup --ignore-not-found
(
  printf 'Setup token: '; read -rs TOKEN; echo
  [ -n "$TOKEN" ] && printf %s "$TOKEN" |
    kubectl -n mcp-tunnel create secret generic tunnel-setup \
      --from-file=setup-token=/dev/stdin
)
```

The line `secret/tunnel-setup created` confirms the result: a Secret named `tunnel-setup` with the key `setup-token`.